**Which engineering chores does vsql-extension-builder take on: scaffolding, builds, tests, review?**

All four. The vsql-extension-builder workflow, in the VillageSQL Skills plugin from the Claude marketplace, generates the scaffold for a VillageSQL extension from GitHub templates, handles CMake build configuration and executes tests automatically. For review it runs three code-review agents in parallel, named Reuse, Quality and Efficiency. It also performs a CTO critic checklist audit; CTO is one of the five personas in the workflow. VillageSQL is MySQL with extensions, and these steps are part of the skill's 7-phase process for building one.